Several eval reports for a Claude-based news summarizer are circulating in a team chat, and nobody can tell which data folder each came from. One engineer has been typing dates into file names to keep track.

The hillclimb eval report format has a place for this. In `state.json` (schema v2), the file from which the renderer builds `report.html`, the optional `source` object records provenance and is shown as a grey header bar:

```ts
source?: {
  path:         string,
  n_files:      number,
  content_sha:  string,
  generated_at: string,
}
```

`path` is the relative path of the data directory and `n_files` is the file count. `content_sha` is a sha256 computed over the sorted (relpath, file-sha) pairs, which lets teammates compare the data behind two reports. `generated_at` is an ISO 8601 timestamp, replacing the hand-typed dates.